`CLAUDE_CODE_DISABLE_AGENT_PROGRESS_SUMMARIES` turns off subagent progress summaries in the Claude Agent SDK for TypeScript when it is set to `1`. It takes effect even when `agentProgressSummaries` is `true`, so the variable wins over that option.

```bash
CLAUDE_CODE_DISABLE_AGENT_PROGRESS_SUMMARIES=1
```

The release notes for version 0.3.323 announced it and stated that it had been available since version 0.3.318.